**The Claude Code status line is limited to one row, isn't it? I've been cramming everything into a single string.**

It isn't limited to one row. A status line script in Claude Code can output several lines for a richer display, and each output statement becomes a separate row: `echo` in Bash, `print` in Python, `console.log` in Node.js. This Python script produces two rows, with the model name on the first and the estimated session cost on the second:

```python
#!/usr/bin/env python3
import json, sys

data = json.load(sys.stdin)
model = data['model']['display_name']
cost = data.get('cost', {}).get('total_cost_usd', 0) or 0

print(f"[{model}]")
print(f"${cost:.2f}")
```